A warehouse-inventory assistant relies on the API to guarantee that Claude's tool arguments and JSON replies fit a schema. Its organization already uses customer-managed encryption keys (CMEK), and the team is moving the assistant from Claude Opus 5.5 to Claude Fable 5.2.

Those guarantees come from structured outputs, a feature with two parts: strict tool use and JSON outputs. Claude Opus 5.5 supports structured outputs in a CMEK organization, but Claude Fable 5.2 and Claude Mythos 5.2 have neither part there.

The migrated requests need these edits:

- Take `strict: true` off the tools and delete `output_config.format`.
- Set `tool_choice` to `auto`, since forcing a tool returns a 400 error on Claude Fable 5.2, and name the desired tool in the instruction.
- Check tool inputs and model output against the schema in the application's own code before updating stock records.